A designer who codes, Priya attaches mockups to her Claude Code prompts and forgets which picture is which. She also loses text that she cut two edits ago, and she scrolls a long way when hunting for plugins.

Claude Code 2.0.73 (December 19, 2025) added something for each annoyance. Clickable `[Image #N]` links open an attached image in the default viewer, so Priya clicks the link to see that mockup. For cut text, there is the kill ring, the history of text she has cut: after ctrl-y yanks (pastes) an entry, alt-y performs a yank-pop and cycles through the kill ring history. On the plugin discover screen, the release added search filtering, where she types to filter plugins by name, description or marketplace.